An architecture studio's assistant calls a rendering function that takes minutes. The whole conversation stalls meanwhile, so the developer returns a fake "working on it" result and polls on the side.

Claude Platform has async tools, documented in their own set of pages under `https://platform.claude.com/docs/en/agents-and-tools/tool-use/`:

- `async-tools.md`
- `make-tool-calls-async.md`
- `async-tool-loop.md`
- `handle-async-tool-output-safely.md`
- `manage-async-tool-calls.md`
- `async-tools-with-other-features.md`
- `async-tool-errors.md`

The developer should go through these before extending the polling workaround, including the pages on safe output handling and errors.

The basics of tool use in the Claude API sit at `https://platform.claude.com/docs/en/agents-and-tools/tool-use/overview.md`. That page covers the tool definition schema, the `tool_choice` options and handling tool results, which is what the studio needs for defining the rendering function as a tool in the first place.